**Auto mode disappears after a rules change in Claude Desktop on 3P**

When Auto mode, the mode where a safety classifier reviews Claude's actions, switches off right after an administrator edits its rules, the edit itself may be the cause. A typo in a member name, or JSON that runs past 16,384 characters, produces a value Claude Desktop cannot read, and Auto mode remains off until someone fixes it. The key to inspect is `autoModeRules`.